Five phrases are registered as triggers for one skill in the Zoom plugin for Claude, published in Anthropic's anthropics/knowledge-work-plugins repository. Two relate to signatures: "webhook signature" and "x-zm-signature". One names the general topic, "zoom webhook". Another concerns subscribing, "event subscription", and the last refers to cloud recordings, "recording completed webhook". All five belong to `setup-zoom-webhooks`, the plugin's reference skill for Zoom webhooks.